**Q: "There's an issue with the selected model." What issue, and how do I fix it in the Claude Code CLI?**

The configured model name wasn't recognized, or your account lacks access to that model. In an interactive session the message reads:

```text
There's an issue with the selected model (claude-...). It may not exist or you may not have access to it. Run /model to pick a different model.
```

The closing hint varies by surface, and so does the fix. In the interactive CLI, run `/model` and pick from the models available to your account. In non-interactive mode (`-p`), the hint reads `Run --model`. There, pass `--model` with a valid alias or model ID, or set the `ANTHROPIC_MODEL` environment variable.